# Pairing session: two engineers write the `runc` RuntimeClass for self-hosted Claude Managed Agents

**Mira:** Our Kubernetes nodes can't run gVisor or Kata, so the Managed Agents sandboxes go on `runc`, the standard container runtime. Where do I set that?

**Tom:** In a RuntimeClass. That one Kubernetes object decides two things for sandbox pods: which runtime they use and which nodes they run on. You create a class for `runc`, and afterwards you name it in the sandbox values file. Save this as `runc.yaml`:

```yaml
apiVersion: node.k8s.io/v1
kind: RuntimeClass
metadata:
  name: runc
handler: runc
scheduling:
  nodeSelector:
    cma.anthropic.com/sandbox-node: "true"
  tolerations:
    - key: cma.anthropic.com/sandbox-node
      operator: Equal
      value: "true"
      effect: NoSchedule
```

**Mira:** What does the `nodeSelector` match?

**Tom:** A label that you put on each sandbox node beforehand: `cma.anthropic.com/sandbox-node=true`. The selector names the same key with the value `"true"`.

**Mira:** The toleration repeats that key. Is it redundant?

**Tom:** No, it corresponds to the taint. Each sandbox node also carries `cma.anthropic.com/sandbox-node=true:NoSchedule`, and that taint is what keeps other pods off the node. The key, value and effect in the toleration are the same as in the taint.

**Mira:** Could I start with only `handler: runc` and add the rest later?

**Tom:** Don't. Without the `scheduling` block, sandboxes can run beside our other workloads. Under `runc`, agents' commands share the node's kernel, and a kernel flaw can give an agent control of the node and every pod on it.

**Mira:** Then the whole file goes in as written.

**Tom:** Yes. Run `kubectl apply -f runc.yaml` to create the class.